**Q: We make several follow-up Claude API calls with the same skill. Is there a way to avoid loading it from scratch each time?**

Yes, reuse the container. With Claude Skills (beta `skills-2025-10-02`), `container` is the parameter of `client.beta.messages.create()` in the Anthropic Python SDK that names the skills to load, and a response comes back with a `container.id`. Among its token optimization tips, the Claude Cookbook notebook "Introduction to Claude Skills" (October 2025) recommends using the `container.id` from a previous response, which avoids reloading skills. In practice, keep that ID from your first response so that later requests can reuse the same container.